To test his error handling, a QA engineer gave his agent's tool server a wrong address and expected an exception. None arrived, his catch block never ran, and his alert stayed silent.

This is how the Claude Agent SDK behaves. A Model Context Protocol (MCP) server that fails to connect doesn't make `query()` throw in TypeScript or raise in Python, so try/catch and try/except can't detect it. The problem shows up in the `system` message with subtype `init`, which Claude Code emits at the start of each query with every server's status. In TypeScript, his message loop needs a check like this:

```typescript
if (message.type === "system" && message.subtype === "init") {
  const unavailableServers = message.mcp_servers.filter(
    (s) => s.status === "failed" || s.status === "needs-auth"
  );
  if (unavailableServers.length > 0) {
    console.warn("Unavailable MCP servers:", unavailableServers);
  }
}
```

Servers still `"pending"` at that point need a later status check.